Working on a document that holds personal information through the Deid application is the job of one component in a Claude marketplace plugin made by roselabs; that component is named deid, in lowercase. A second component, capitalized as Deid, is listed as running on your computer. Together these two make up what is included in the Deid plugin, which gives Claude text with names replaced by placeholders.